**I've run software rollouts before and usually start with one team. Should a Claude Cowork pilot work the same way, and who should be in it?**

Anthropic's guide "Deploying Claude across your organization" recommends two or three champion teams instead of one. Its reasoning is that a single team yields only one data point, while a handful gives enough evidence to separate the pattern from the particular team. For selection, the guide advises choosing teams whose lead is motivated and already experimenting with AI. It says such teams will surface the real use cases for Claude Cowork faster than a top-down mandate would.